**Q: How do the Research Desk agents learn to use edgartools, and what can their sandbox reach on the network?**

They learn it from a custom Skill. The Research Desk workshop in anthropics/cwc-workshops ships `skills/edgartools/SKILL.md`, which teaches the agents the API of `edgartools`, the library used to read SEC filings. The Skill is uploaded through the Skills API at provision time, the one-time step that sets up the desk, and it is attached to the analyst agents.

The agents' Claude Managed Agents environment is a cloud container with `edgartools` preinstalled. Networking in that container is limited to SEC hosts and package hosts.